Whether the job is one package or a high volume of shipments, multi-carrier shipping can be done from Claude by adding the Shippo connector found in the Claude marketplace. Multi-carrier here means working with many shipping carriers, among them USPS, UPS, FedEx, and DHL. Everything the connector does, such as comparing rates or buying labels, is carried out against the Shippo account that belongs to the user.